A developer at a small travel company wants a working example of a chat app in which an AI agent answers live, and she would rather not adopt a chat library or stand up storage for messages. The road trip planner in the anthropics/claude-quickstarts repository, under `managed-agents/roadtrip-planner`, matches that. It is a Next.js chat built directly on a Claude Managed Agent session, with no chat framework and no database. The session's event log is the app state, so it serves as the message list. The quickstart teaches four API features: session event streaming with `event_deltas`, the `injection_location` field on vault credentials, per-session `agent_with_overrides`, and `multiagent` coordinator rosters. Its CLAUDE.md adds that a change needing a database does not belong in this quickstart.